**The handle checklist at the Mine gate**

The handle checklist is a standalone part of the Phase 1 (Mine) gate post required by the `oncall-setup` skill in Anthropic's oncall-kit. Claude lists every handle in the proposed routing tree and every action target in a correlation row, meaning anyone who could ever be @-mentioned or paged. Each goes on its own line for individual confirmation. The skill's stated reason is that these are the rows a poisoned or mistaken mining pass would weaponize.